A computer science student writes a C++ class to receive events from Zoom's video library. She only cares about a few events, so she implements those, and the build stops with a complaint about an abstract class.

For the Zoom Video SDK for Windows, the `video-sdk/windows` skill in the partner-built Zoom plugin explains these errors as missing virtual method implementations. Her class is a delegate, the object whose methods the SDK calls back, and some of its virtual methods are still unimplemented. The skill sends readers to its Delegate Methods reference, `references/delegate-methods.md`, which covers all 80+ callback methods. Her next step is to compare her class against that list and implement whatever is absent. The plugin lives in the GitHub repository anthropics/knowledge-work-plugins.